**Defining a tool inside `tool_addition`**

*Must every tool that I add mid-conversation in the Claude Messages API be declared in `tools` first?*

Under the `inline-tools-2026-09-15` beta, it doesn't have to be. A `tool_addition` block makes a tool available from that point onward, and with this beta its `tool` may be a reference to a tool defined earlier in `messages`, or a `tool_definition` object. The `definition` field holds the same object as a `tools` entry, of any kind that `tools` accepts.

```json
{
  "type": "tool_addition",
  "tool": {
    "type": "tool_definition",
    "definition": {
      "name": "lookup_order",
      "input_schema": {"type": "object"}
    }
  }
}
```

An inline `mcp_toolset` definition has a further condition: it also requires `mcp-client-2026-09-15` or a later MCP beta.